**Okta is ready. What goes on the server side?** *Self-hosted Claude Managed Agents. YAML appreciated.*

Add an entry under `auth.issuers` in the settings file, then restart your servers:

```yaml
auth:
  issuers:
    - name: okta
      issuer_url: https://login.example.com/oauth2/default
      audiences: [api://cma-server]
      roles:
        - group: cma-admins
          role: admin
        - group: "eng-*"
          role: developer
```

`name` labels the issuer, and `issuer_url` has to equal the `iss` claim in your tokens. `audiences` lists the values a token's `aud` claim can carry, and `roles` turns groups into roles.

Don't reuse these `roles` entries with a provider such as Google or GitHub Actions. Those providers sign tokens for every customer under a single issuer URL, so an outsider can obtain a token for your audience, and group mappings like the ones above aren't safe there.